**Making Claude Code fetch a fresh MCP tool list**

Claude Code asks a Model Context Protocol (MCP) server for its tool list, rather than reading the saved copy, on the first connection after that server's discovery cache entry has been dropped. The cache requires v2.1.221 or later. Open `/mcp` and go to the server's menu, where three actions can drop the entry: **Disable**, **Clear authentication**, and, for a server that is connected or failed, **Reconnect**. One case differs: when the status is `cached`, the entry survives and the server simply connects now if you pick **Reconnect**.